# Questions and answers on strict tool use in the Claude API

**What does strict tool use do?**
It makes the arguments that Claude generates for a tool follow the JSON Schema in the tool's `input_schema`. Your functions then receive arguments of the correct types. You enable it by adding `"strict": true` to the tool definition, at the same level as `name`, `description` and `input_schema`.

**What exactly is guaranteed, and when?**
Both guarantees depend on the response's stop reason, the value that says why it ended, being `tool_use`. In that case the `input` of the `tool_use` block strictly follows `input_schema`. The tool `name` is also always valid, drawn from the tools supplied in the request or from server tools.

**Is the tool name covered, or only the arguments?**
The name is covered as well, under the same `tool_use` condition.

**Does turning it on mean my prompts are stored?**
No. Your prompts and Claude's outputs are not stored. Only the JSON schema is cached.

**How long does the cached schema last?**
It is held for up to 24 hours since it was last used, so the period is measured from the most recent use and not from the first.

**Is strict tool use eligible for zero data retention?**
Its zero data retention (ZDR) eligibility is qualified. Restrictions apply to Covered Models, a category of models that Anthropic defines, and the schema caching described above is part of the terms. Strict tool use falls under the same retention note as JSON schema enforcement because it uses the same grammar pipeline.